**I assume a policy-monitor sweep in the ai-governance-legal plugin just gives me a list of problems and leaves the drafting to me. Correct?**

No, the sweep drafts language too. In sweep mode, the policy-monitor skill in Anthropic's claude-for-legal repository tells Claude to scan the outputs folder for files added since the last sweep. From each output it extracts the approved practices and diffs them against the current policy commitments and the use case registry, which is the plugin's list of approved, conditional and never use cases. For every gap, Claude is told to quote the current policy, describe the gap and draft suggested language. It also flags any use case that appears in the outputs but has not yet been added to the registry. The drafts are for attorney review.